**Keeping the environment's key out of the pods where agents work**

Marcus prototyped his own way to run Claude Managed Agents sessions on Kubernetes: he copied the environment key into every pod so that each one could pick up work. It bothers him that the key sits right where agents run commands.

The self-hosted sandboxes for Claude Managed Agents, in the `sandboxes/` directory of anthropics/anthropic-cli, are arranged differently. A single `cma-dispatcher` pod holds the environment key. That pod polls the environment's work queue, gives each session its own sandbox pod, and hands the pod its work secret over TLS. The work secret embeds a short-lived session token. The sandbox pod never sees the environment key. By deploying the Helm chart in place of his prototype, Marcus leaves the key with the dispatcher alone.